**Excluded a role, but the member is still inspected**

*I gave a colleague our excluded role, yet Inference hooks still send her prompts to our AI security server. Also, why can't I pick User in the exclusion list?*

Check what she is set to. In a Claude Enterprise organization, holding an excluded role is not enough: Inference hooks skip a member only when that member is also set to **Custom roles**. If she is set to something else, she stays inspected.

**User** is missing because built-in roles are never offered. You can exclude only custom roles that your organization created, and you manage who holds them through **Manage roles**. Editing the exclusions takes identity management permission. Keep the scope in mind too: an exclusion covers a user's interactive sessions.